Claude Fable 5.2 in pre-release form traded score for cost relative to Claude Fable 5.1 on DeepResearch Bench II. Anthropic's November 3, 2026 figures for the 44 fully graded research tasks are below.

| Effort | Fable 5.2 cost per task | Fable 5.1 cost per task | Fable 5.2 score gap (95% interval) |
| --- | --- | --- | --- |
| `low` | $1.50 USD | $3.85 USD | -5.8 (-8.0 to -3.5) |
| `medium` | $2.20 USD | $4.77 USD | -7.0 (-9.3 to -4.8) |
| `high` | $4.86 USD | $6.10 USD | -4.7 (-6.4 to -3.1) |

None of the three intervals includes zero.